**Request succeeded, but Claude's boxes all sit in a smaller area than my image**

*Chatty version: I sent a big chart, got a 200, and the boxes look shrunk toward the top-left. What happened?*

The likely cause is that the image exceeded the model's native resolution. By default the Claude API downsizes such an image instead of refusing it, and the coordinates describe that smaller version, so they need rescaling to match your file.

Downsizing only applies within the API's request limits, such as 8,000 px on the longest side and a stricter per-image limit on many-image requests. Beyond those, the request fails with a validation error. Two other cases are rejected rather than resized: images marked `"oversized_image": "error"`, and oversized `tool_result` screenshots or zoom images returned to the computer use and browser use toolsets.